Keeping Sealed Safety Data in your own cloud account while calling a model like Claude Fable 5.2 is possible for eligible organizations. Sealed Safety Data means the prompts, responses, and model reasoning that are stored encrypted in Anthropic's format. In this arrangement it lands in storage the organization owns, and Anthropic retains no prompts or responses, so Claude's most capable models run under Zero Data Retention (ZDR). The offering that works this way is in beta and is named Enterprise Frontier Safeguards (EFS).